The `risk-classifier` worker in Launch Radar, a Managed Agent template in anthropics/claude-for-legal, reads the user's risk calibration from `../../product-legal/CLAUDE.md`. That file is populated by running `/product-legal:cold-start-interview`. A user who hasn't run the cold-start can either do so first or hand-author a CLAUDE.md with "Usually blocks / Usually requires work / Usually FYI" tables before the first scan. Without calibration, the classifier falls back to keyword triggers only, which the README describes as noisy.